**Feeding PCM audio through a virtual microphone in the Zoom Video SDK on Windows**

An app that needs to send its own audio into a Zoom Video SDK session on Windows can act as a virtual microphone. The interface to implement is `IZoomVideoSDKVirtualAudioMic`; the work involves sending PCM audio and matching the sample rate. Developers can study this audio injection in Zoom's official sample VSDK_sendRawAudio, which the Zoom plugin for Claude describes in its Video SDK Windows skill.